Knowing whether a message arrived, through either a delivery timestamp or the exact reason it failed, is what one Claude marketplace plugin says it gives Claude in place of guesswork. That plugin is Bird. By Bird's account, a connected Claude uses three routes: Bird Realtime for pushing live events to open browsers and apps, Bird SIP trunks for calls, and Bird's own sending infrastructure and carrier connections for email, SMS and WhatsApp.